On her second week at a crossword app, a new hire updates the team wiki for the puzzle-testing agent. She marks only the path for running jobs with retention notes, assuming the paths that hold configuration follow different rules.

All three paths need the same note. The data handling rules of Claude Managed Agents, which is in beta, apply to these endpoints:

- `/v1/agents`
- `/v1/sessions`
- `/v1/environments`

An agent defines the model, system prompt, tools, MCP servers, and skills; an environment configures where sessions run; a session is a running agent instance. For HIPAA the status is not eligible, and it extends to every Managed Agents sub-feature. For Zero Data Retention (ZDR) the status is also not eligible, with one exception that belongs in her note: self-hosted Managed Agents under Legacy ZDR.